**Finance wants token usage down, and we can live with slightly weaker answers. Which effort level on Claude Opus 4.8 fits, and what if it backfires on the difficult requests?**

That situation is what `medium` is for. On Claude Opus 4.8, `medium` effort is good for cost-sensitive use cases that need to reduce token usage and accept lower intelligence in return. The warning sign on hard workloads is under-thinking, where the model reasons less than the problem needs. If you see it at `medium`, the first lever is to raise the effort parameter. Prompting for more thinking directly is available too, when you need finer control. For most intelligence-sensitive use cases, the recommended minimum is `high`, so check that those requests aren't running at `medium`.